# Code walkthrough: a probe that guards a cache of Claude Tag API IDs

A Python service caches channel and workspace IDs from the Claude Tag API, a beta for Claude Enterprise organizations only. Those IDs aren't permanent, so the service must decide what a `404` says about a cached entry. The two helpers below make that decision.

```python
def error_code(body):
    details = body.get("error", {}).get("details") or {}
    return details.get("error_code")

def judge_uncoded_404(probe_status):
    if probe_status == 200:
        return "correct the IDs"
    if probe_status == 404:
        return "keep the ID; check beta header and organization"
    return "keep the ID; fix this error first"
```

`error_code` reads `error.details.error_code`, which a response can hold when a status has several causes. When it finds nothing, the HTTP status guides the handling. A service that uses an SDK or the `ant` CLI should be on the latest version before any of this is debugged.

`judge_uncoded_404` takes the status of a probe: a list-workspaces request with the same key and headers and no filter. The probe names no resource, so no bad ID can affect it. For a failed channel setup, check the setup conditions in Slack before probing.

A `200` points to an ID in the failed request's path, body or query. For a cached ID, the channel or workspace was removed or got another ID. The service finds the workspace in the list, or looks the channel up by Slack's own IDs.

A `404` on the probe means that every endpoint is failing. Either `anthropic-beta: experimental-claude-tag-2026-10-21` wasn't sent, or the API isn't enabled for the organization. The cached ID might still be valid in this branch and the last one, so the service keeps it.